**Archive Session Thread (Managed Agents API, Amazon Bedrock, beta)**

Archive Session Thread is the endpoint that archives a session thread in the beta Managed Agents API for Amazon Bedrock. It is called with `POST`, whereas the endpoints that list threads, get a thread, list its events and stream its events use `GET`. The path identifies the session with `session_id` and the thread with `thread_id`, then ends in `/archive`:

```
POST /anthropic/v1/sessions/{session_id}/threads/{thread_id}/archive
```